Viktor wrote a small login service years ago and now reuses it for a warehouse MCP server. With the Claude connector, the sign-in starts, then breaks when Claude asks for a token. His logs show an unfamiliar `code_challenge` value that his code never handles.

That value belongs to PKCE, the authorization code protection used in the MCP authorization flow. Claude includes a PKCE `code_challenge` with `code_challenge_method=S256` in every authorization request. If the authorization server doesn't implement S256 PKCE, the flow fails at the token endpoint, a common cause of "Authorization with the MCP server failed."

Viktor needs to implement S256 PKCE. The MCP authorization spec also requires authorization servers to advertise support, so spec-compliant clients can verify it before starting the flow. His authorization server metadata should include:

```
"code_challenge_methods_supported": ["S256"]
```